Jonas, a site reliability engineer, runs `claude update` before lunch. Claude Code prints `Checking for updates` and then sits there. He stops it and tries `claude doctor`, which hangs as well and prints no output at all.

These two symptoms share one fix in Claude Code: move the directory that sits at a shell config path. A shell config path is the location where a shell's configuration file normally lives, such as `.zshrc` for zsh or `.bashrc` for bash. The thing to look for is a directory occupying such a path.

Jonas checks his home folder and finds that an old dotfiles experiment left a directory at one of those locations. He moves it elsewhere and runs the command again:

```bash
claude update
```

Either hang alone, `claude update` after `Checking for updates` or a silent `claude doctor`, calls for the same step.